**Q: I've been sitting on the Gmail tab watching Claude scan, afraid that clicking away will stop it. Do I need to stay here?**

You can leave the tab. Claude in Chrome keeps working in the background when you switch to other tabs, so an inbox scan carries on while you do something else in the browser. The one condition is that Chrome itself stays open.

If you'd like to know when it's time to come back, turn on notifications in the Claude in Chrome extension settings. You'll then be alerted when Claude finishes the task or needs your approval.